`.env` on the first host is the file to edit when a Docker Compose install of a Claude Enterprise MCP tunnel has a wrong domain or ID. Correct `TUNNEL_DOMAIN`, `TUNNEL_ID` or both there, using the values an Owner (Owner or Primary Owner) reads on the correct tunnel's page, and don't deploy the edit yet. Commands run in the install's deployment directory unless a step says otherwise. A research preview tunnel must be on release 3.0.0 or later.